The reg-feed-watcher source catalog in Anthropic's claude-for-legal regulatory-legal plugin lists four law firms as secondary sources. Hogan Lovells offers per-practice RSS sub-feeds at `https://www.hoganlovells.com/en/rss`. Covington & Burling's topic blogs, InsidePrivacy, Global Policy Watch, Inside Global Tech and Inside Tech Media, are WordPress-style sites with a standard `/feed` endpoint, which should be verified per blog. For WilmerHale and Wilson Sonsini, the catalog located no consolidated public RSS, and email subscription is their primary channel.